A developer at a video production company is writing a loop that gathers Claude's configuration for the Slack channels of each workspace. Every workspace record has two identifiers, one starting with `slws_` and one like `T01ABCD2EFG`, and she must choose which to pass to the next call.

In the Claude Tag API (beta, Claude Enterprise organizations only), List Slack Channels takes Slack's own ID for the workspace, not the `slws_` ID. After calling List Slack Workspaces, she reads it from each workspace's `slack.workspace_id`. The field name depends on the SDK language:

| Language | Field |
|---|---|
| Python | `slack.workspace_id` |
| Java | `slack.workspaceId` |
| PHP | `slack.workspaceID` |
| C#, Go | `Slack.WorkspaceID` |

The `slws_` ID is still worth keeping. It appears as `slack_workspace_id` in a channel's `sources`, which name where each setting comes from, and in the targets that record where access is attached.